**Case and quoting in `.claude/approvals.yml`**

The Claude Approvals policy file, `.claude/approvals.yml`, has fixed conventions for case and quotes. Keys are lower case, and so are fixed values such as `observe` and `approves`. Every purpose, every `paths` pattern and every condition goes in double quotes. An unknown key makes Approvals refuse the file.

```yaml
- purpose: "A change in a .claude folder takes two people."
  paths: ["**/.claude/**"]
  verdict: { claude: comments, seats: 2 }
```